**Q: We turned on matter workspaces in the regulatory-legal plugin. I assume policy-diff now looks across all our matters for useful context?**

No, not unless you have switched that on separately. With matter workspaces enabled, the policy-diff skill in Anthropic's claude-for-legal repository tells Claude never to read another matter's files unless `Cross-matter context` is `on`. What it does load is the active matter's `matter.md`, which supplies matter-specific context and overrides. Outputs are written to that matter's own folder, where `<matter-slug>` stands for the matter's identifier:

```
~/.claude/plugins/config/claude-for-legal/regulatory-legal/matters/<matter-slug>/
```